Ending up on a previous-generation Claude model by accident is a risk for Go developers who let the SDK's predefined names make the choice. Those names trail behind model launches, and one release of the Claude API Go SDK might define them for older models alone. They are the typed `anthropic.ModelClaude*` constants, and their presence should carry no weight when selecting a model. Writing the id as a string, such as `Model: "claude-haiku-5-5"` for a current cheaper tier, avoids the pitfall.